Sunniva's reporting script prints when each role was made and when it last changed. She wrote it to hand every date value straight to a parser, and a reviewer asked what happens if a value is empty.

The reviewer's question is valid for the Claude API's Get Compliance Role endpoint, `GET /v1/compliance/organizations/{org_uuid}/roles/{role_id}`. Its response has two timestamp fields: `created_at`, the time the role was created, and `updated_at`, the time it was last updated. Both have the type string or null. When a value is present, it is an RFC 3339 date-time string, such as `2025-03-12T18:22:41.123456Z`.

Sunniva changes two things. She checks each field for null separately, since either one can be null, and prints a placeholder in that case. For present values, she uses an RFC 3339 parser that handles the fractional seconds shown in that sample timestamp.